Custom handling of failed tools in TypeScript starts with reading results before Claude's beta tool runner sends them. On a `tool_use` turn, get the pending message, confirm that it exists and has non-string `content`, then test `block.type === "tool_result" && block.is_error`. Logging lets the loop carry on, and throwing halts it. The method that supplies the message is `generateToolResponse()`.

```typescript
for await (const message of runner) {
  if (message.stop_reason !== "tool_use") continue;
  const pending = await runner.generateToolResponse();
  if (pending && typeof pending.content !== "string") {
    for (const block of pending.content) {
      if (block.type === "tool_result" && block.is_error) {
        console.error(`Tool error: ${JSON.stringify(block.content)}`);
      }
    }
  }
}
```